Oskar's company uses Claude Platform on AWS, and his shell holds AWS credentials. He copied a colleague's command for fetching vaults, but it points at `api.anthropic.com` and expects a bearer key.

On Claude Platform on AWS, the beta List Vaults endpoint, `GET /v1/vaults`, is reached at a regional AWS address, and curl signs the request with SigV4:

```bash
curl https://aws-external-anthropic.$AWS_REGION.api.aws/v1/vaults \
    -H 'anthropic-version: 2026-10-21' \
    -H 'anthropic-beta: managed-agents-2026-04-01' \
    --aws-sigv4 "aws:amz:$AWS_REGION:aws-external-anthropic" \
    --user "$AWS_ACCESS_KEY_ID:$AWS_SECRET_ACCESS_KEY" \
    -H "x-amz-security-token: $AWS_SESSION_TOKEN" \
    -H "anthropic-workspace-id: $ANTHROPIC_AWS_WORKSPACE_ID"
```

The region appears twice, in the host name and in `--aws-sigv4`. The `--user` option carries the access key ID and secret, `x-amz-security-token` carries the session token, and `anthropic-workspace-id` carries the workspace ID. Oskar keeps the version and beta headers unchanged.